**Archive versus delete in Claude Managed Agents**

Archive keeps a Claude Managed Agents resource's record available for audit and retrieval, tears down any live container, and stops the resource from counting against workspace quotas. Delete, offered for only some resources, removes the record entirely. Archive is the right call for most workflows. Delete is for cases where the record specifically has to be gone, such as test cleanup. The Python calls below archive a session and an agent created earlier.

```python
client.beta.sessions.archive(session.id)
client.beta.agents.archive(agent.id)
```